Read first, check second, test third: that is the order before new hook code executes for the self-hosted Agent Proxy in Claude Code, and even a trial run has to wait for the reading. The review covers the installed file in full (or the matching data in the ConfigMap) plus every file it runs, compared against the rules for writing such hooks. The code under review is the request hook, which sees each session's `Authorization` and bodies and is stored under the name `request`.